**The authorization code and retries after a timeout**

The authorization code in Linked billing (beta, Claude Platform OAuth) is what the back end exchanges at `auth.claude.com` after a customer approves the app. It works once and expires after 5 minutes. Sending it again after a timeout is safe. If the first attempt never reached `auth.claude.com`, a retry within the 5 minutes succeeds. If the first attempt got through, the retry returns `invalid_grant` and changes nothing.